`gh pr create` and `glab mr create` are the two commands that cause Claude Code to link a session to a newly created pull request. When Claude runs either one to create the PR, the session it is working in becomes associated with that PR. The link is also made when Claude works on a PR that already exists. Linked sessions are the ones that the session picker lists after `claude --from-pr` is run with the PR number.